**Some of my Claude API requests are slow to start producing text. I assumed that delay is purely a network problem. Is anything else involved?**

The network is only one of several candidates. The delay you're describing is time to first token (TTFT), the time a language model needs to generate the first token of its output after it receives a prompt. Factors that can influence it include the size of the model, the capabilities of the hardware, network conditions, and how complex the prompt is. If your connection looks healthy, it is worth comparing which model the slow requests use and whether their prompts are more complex than those of the fast ones.